**The recovery example for rejected credit tokens: method and constraint**

"Recovering from a rejected fallback credit retry" is a Claude Platform example with one method and one constraint. It applies when an application retries with a fallback credit token and the Claude API rejects that token. The method is to step down, making each new retry simpler than the one before it. The constraint concerns server tools: the sequence of retries must not cause them to run twice. Like the other refusals and fallback examples, it comes with a sample and the result that the sample produces.